**Which interrupted Claude blocks are reported, and which is not**

A response that stops inside a `redacted_thinking` block reports no partial item, because that block has no incomplete type. Other interrupted blocks are labeled: tool calls as `incomplete_tool_use`, `incomplete_server_tool_use` or `incomplete_mcp_tool_use`, thinking as `incomplete_thinking`, and text as `incomplete_text` or `incomplete_connector_text`. The set is open to new types. These labels are the item types of `incomplete_content`, the list that the Claude API's Resumable Messages beta uses for the block in progress at a pause.